A domain-restricted sharing policy in Google Cloud, which confines IAM grants to an organization's members, can take as long as 15 minutes to reflect a change. That delay matters when your admins adjust it so that a project being linked in Claude Platform's Verification Portal can grant a role to Anthropic's verifier service account. Some policies can allow only whole organizations. If yours is one of them, request the ID to allow from your Anthropic account team.